A vending-machine restocking app asks Claude which slots are empty and draws markers on the photo. Its developer wrote conversion math to realign the markers and no longer trusts it.

Claude returns pixel positions in the image it processes, which is your image after any server-side resize. Two safeguards keep those positions aligned. The most reliable approach is to resize the photo yourself, before upload, to the size the model's resolution tier accepts. The coordinates then need no conversion.

That protection lasts only while the pipeline keeps producing the right sizes. The second safeguard is the optional `transformations` field on the image block of a Messages request:

```json
{
  "type": "image",
  "source": { "type": "base64", "media_type": "image/png", "data": "..." },
  "transformations": { "oversized_image": "error" }
}
```

A marked photo that would be resized is then rejected with a 400 `invalid_request_error`.